Developers who build natively compiled applications from a single codebase, targeting mobile, web, desktop and embedded devices, can get Claude support for that work from one plugin. It installs the Dart MCP server together with Flutter/Dart Skills. The plugin appears in the Claude plugin marketplace under the name Dart and Flutter, where it is described as the official Claude plugin for Dart and Flutter.